The use classification in Anthropic's Verification Portal (portal.anthropic.com) sorts each organization that is getting Enterprise Frontier Safeguards (EFS), a beta on Claude Platform, into one of two groups. **Internal use** covers an organization where the company's own team is the only group using Claude, with coding help as a typical case. **Customer use** covers an organization whose product or service is used by people outside the business. Charging nothing for the product doesn't move it out of that second group, and neither does a design in which end users have no way to prompt the model.